A client that asks an MCP (Model Context Protocol) server for its tools under the 2026-07-28 schema has to send four things: the JSON-RPC version `"2.0"` in `jsonrpc`, a `RequestId` in `id`, the string `"tools/list"` in `method`, and a `PaginatedRequestParams` value in `params`. Leaving `params` out does not match the type, because it is required like the others. Three fields (`jsonrpc`, `id`, `params`) are inherited from `PaginatedRequest`, and `method` overrides the parent's. The resulting type is `ListToolsRequest`:

```typescript
interface ListToolsRequest {
  jsonrpc: "2.0";
  id: RequestId;
  params: PaginatedRequestParams;
  method: "tools/list";
}
```